**Q: Two names keep coming up in our planning meetings, "Signing in with Claude" and "Linked billing." Are these separate products or one thing?**

They are two features built on the same foundation, Claude Platform OAuth, in which people use their Claude account to approve what your product asks for. Signing in with Claude covers identity: your users register for your product and log in to it with their Claude account. Linked billing covers payment: a customer's own Claude organization pays for the Claude usage that happens inside your product.

Plan with the status in mind. Claude Platform OAuth is a Beta Service, meaning prerelease software. Its endpoints, parameters, and behavior can change while the beta runs, and it might not be suitable for production use.